**Q: Per-user Claude Code changes (settings, plugins, private memory): are they in the compliance feed?**

Yes, for changes made to the user's data on Anthropic servers. The Compliance API's `GET /v1/compliance/activities` endpoint uses four activity types for them:

- `claude_code_user_memory_updated`: the user's synced private memory was updated or deleted.
- `claude_code_user_settings_updated`: the user's synced settings were updated or deleted.
- `claude_code_user_plugins_updated`: the user's plugin selections changed, meaning which plugins are installed and enabled.
- `claude_code_user_marketplaces_updated`: the user's plugin marketplace selections changed.

Deletions of synced memory or settings arrive under the "updated" names. Team memory shared with the organization is a different thing and is logged as `claude_code_team_memory_updated`.